**A waiting `bash` call holds only itself**

A `bash` call that is held for confirmation waits until your client sends a `user.tool_confirmation` event with its decision. In a Claude Managed Agents (beta) session with async tools, a call that waits on you doesn't stop the agent's other work, and the shell's state can change in the meantime. A client that confirms `bash` calls has to expect that change.